On a multiday job such as porting a large codebase, the agent that wrote the code is not the preferred judge of it. For Claude Fable 5, review by a separate agent with a clean context tends to give better results than self-critique. Long-run prompts should therefore say outright that work must be verified, and should hand the checks to those separate reviewers. They are called fresh-context verifier subagents.